**Briefing for policy owners: reading a Policy Redraft Memo**

**What it is.** A Policy Redraft Memo comes from `/policy-redraft`, a skill in the regulatory-legal (Regulatory Counsel) plugin of Anthropic's GitHub repository anthropics/claude-for-legal. The memo proposes marked-up changes meant to close a gap that `/regulatory-legal:gaps` or `/regulatory-legal:policy-diff` identified. Treat it as a first draft for internal review. It is not meant to be applied directly to an approved policy document.

**Flags inside the text.** A `[verify]` tag marks an effective date, threshold, citation or requirement that came from model knowledge or from an unverified origin. The skill requires these tags in the redrafted language itself as well as in the memo.

**The status banner.** Before drafting, Claude is told to check that the rule is current, using the same rule-status check as policy-diff. A `⚠️ RULE STATUS UNVERIFIED` banner means that Claude could not confirm that the rule is in force.

**What remains yours.** Applying the change is the policy owner's action, taken after review and approval. A request such as "apply this for me" falls outside the skill's scope. Claude is instructed to say so, and to add that it will update the gap tracker once told that the redraft has been reviewed and approved.

**The limits Claude works under.** Six hard guardrails, which the skill describes as load-bearing, govern each run:

1. The output is a proposal, not an edit.
2. The gap is never closed in the tracker on the strength of a redraft.
3. Changes are not applied to the policy.
4. The policy version is confirmed before redrafting.
5. The edit is the smallest possible.
6. `[verify]` tags are carried through.

Whenever a request would break one of these rules, the instruction to Claude is to stop and ask.